Omar handles operations for a mapping startup that accesses Claude on Google Cloud (Anthropic managed). He has the URL for removing a Managed Agents session ready and the `gcloud` tool on his laptop, but he does not know what credential to put in the request.

For the beta Delete Session endpoint, the Google Cloud (Anthropic managed) example uses a bearer token printed by `gcloud auth application-default print-access-token`, substituted directly into the `Authorization` header:

```bash
curl https://claude.googleapis.com/v1/projects/$ANTHROPIC_GOOGLE_CLOUD_PROJECT/locations/global/workspaces/$ANTHROPIC_GOOGLE_CLOUD_WORKSPACE_ID/invoke/v1/sessions/$SESSION_ID \
    -X DELETE \
    -H 'anthropic-version: 2026-10-21' \
    -H 'anthropic-beta: managed-agents-2026-04-01' \
    -H "Authorization: Bearer $(gcloud auth application-default print-access-token)"
```

Alongside the token, the request carries two more headers, `anthropic-version: 2026-10-21` and `anthropic-beta: managed-agents-2026-04-01`. Omar keeps all three lines as shown and verifies `$SESSION_ID` before running the command, since the session is deleted permanently.